# How to scope access and retention for a Claude for M365 collector

These steps apply to a custom OpenTelemetry collector for Claude for Excel, PowerPoint, Word, and Outlook in a standard setup, meaning one that no administrator-managed settings document delivers. Your organization owns what it collects.

1. **Start from unfiltered content.** All span attributes are included: prompt text, tool inputs and outputs, and document URLs. The allowlist filter used on the Anthropic path to strip sensitive attributes is not applied. Assistant response text is absent. Treat the endpoint as holding prompt, document, mailbox, and calendar content.

2. **Account for other people's data from Outlook.** Tool outputs can include emails, attachments, and calendar entries that Claude reads, with names and email addresses of senders, recipients, and attendees. A search for a meeting time can bring in other people's free and busy times, and their meeting titles if calendar sharing shows those titles to the user.

3. **Include web activity.** In every add-in, a call that has a tool span records the words of a web search or the full address of a fetched page. The address keeps its query string and drops the user name, password, and everything after `#`. Only `http` and `https` addresses are recorded.

4. **Expect limited redaction.** Seven query parameters have their values replaced by `REDACTED`, in any letter case: `AWSAccessKeyId`, `Signature`, `sig`, `X-Goog-Signature`, `X-Amz-Signature`, `X-Amz-Credential`, and `X-Amz-Security-Token`. The rule extends one level deep to an address carried inside a parameter's value. Any other parameter is stored as written, even when it holds a token or key.